# Code review: a handler that trusts `status` in `WorkflowOutput`

**Context:** The change adds logging for results of the `Workflow` tool in an application built on the TypeScript Agent SDK (`@anthropic-ai/claude-agent-sdk`). The fields of `WorkflowOutput` that the handler touches are declared locally.

```typescript
type WorkflowOutput = {
  status: "async_launched" | "remote_launched";
  taskId: string;
  taskType?: "local_workflow" | "remote_agent";
  workflowName?: string;
  summary?: string;
  transcriptDir?: string;
  warning?: string;
  error?: string;
};

function report(out: WorkflowOutput) {
  if (out.status === "async_launched") console.log("Workflow finished");
  if (out.warning) throw new Error(out.warning);
}
```

**Comment 1: nothing has finished yet.** The `Workflow` tool returns as soon as it accepts the invocation. The final result comes afterward as a task completion, so the log line is wrong.

**Comment 2: a launched status does not prove that the run started.** A script that fails its syntax check still returns `status: "async_launched"`, with `error` set, and it never runs. Test `error` first.

**Comment 3: the cloud case is missing.** `"async_launched"` covers in-process runs only. Runs dispatched to a cloud session report `"remote_launched"`. The optional `taskType` mirrors this with `"local_workflow"` or `"remote_agent"`, and `taskId` identifies the run's background task.

**Comment 4: `warning` should not throw.** It is a non-blocking heads-up, for example that local git state diverges from the pushed branch a cloud session will clone. The field that signals a run that did not start is `error`.

**Comment 5: log something readable.** `workflowName` is the script's `meta.name`, `summary` describes the workflow in one line, and `transcriptDir` is where subagent transcripts are written during execution. All three are optional.

**Suggested revision:**

```typescript
function report(out: WorkflowOutput) {
  if (out.error) throw new Error(`Workflow did not start: ${out.error}`);
  if (out.warning) console.warn(out.warning);
  console.log(out.status, out.taskId, out.workflowName, out.summary);
  if (out.transcriptDir) console.log("Transcripts:", out.transcriptDir);
}
```